**Q: Why is the Claude API rejecting my follow-up request? Claude sent two browser actions and I replied with a result for the last one only, since that's the current state.**

The browser use tool (`browser_toolset_20260801`) requires an answer to every call; leave one out and the next request is rejected. Send a new `user` message with one `tool_result` per `tool_use` block, matched by `tool_use_id`, and echo the block's `toolset_name` on each:

```json
{
  "role": "user",
  "content": [
    {
      "type": "tool_result",
      "tool_use_id": "toolu_01D7FLrfh4GYq7yT1ULFeyMV",
      "toolset_name": "browser",
      "content": [{ "type": "text", "text": "Clicked element ref_3." }]
    },
    {
      "type": "tool_result",
      "tool_use_id": "toolu_01Ez4kLb1nQ2vXo8sJ9pWm3c",
      "toolset_name": "browser",
      "content": [{ "type": "text", "text": "typed: install" }]
    }
  ]
}
```

A short acknowledgment is enough for an action like a click. Calls that failed or were skipped need results too, marked `is_error: true`.